The `user` field identifies the member whom a row describes in the Claude API's List User Activity response (`GET /v1/organizations/analytics/users`). It has three properties: `type`, always `user`; `id`, a tagged identifier such as `user_...`; and `email_address`. On rows aggregated across users, `user` is null. The endpoint serves Claude Enterprise organizations and requires the `read:analytics` scope.

```json
"user": {
  "type": "user",
  "id": "user_...",
  "email_address": "member@example.com"
}
```